An orchestra's operations developer is retiring last season's touring workspace, a classic project in Claude Enterprise. The tour manager had set up a recurring Cowork scheduled task in it for weekly travel summaries, and the developer looks for an API call to clear that as well.

No such call exists. The Compliance API's Delete project endpoint does not delete Cowork scheduled tasks in a classic project, and no other Compliance API endpoint deletes them, even with a key that holds `delete:compliance_user_data`. The person who can remove a task is the user who owns it, working in claude.ai.

The retirement checklist therefore gets a manual line: ask the tour manager to delete the task in claude.ai. The script handles the rest, which is deleting the attached chats (or having them moved out in claude.ai) and then deleting the project.